Songwriters using a lyric-collaboration app trade drafts with Claude Opus 5.5 for hours. The developer would like older verses boiled down once the conversation reaches about 30,000 tokens, and asks how early that can happen.

Threshold compaction, a beta feature of the Messages API, summarizes older context when a request's input tokens reach a number called the trigger. That number has a floor of 50,000, so 30,000 is too low. A `compact_20260112` edit with no trigger waits until 150,000 input tokens, the default. To summarize as early as the API allows, set the minimum, as this Python request does:

```python
client = anthropic.Anthropic()

response = client.beta.messages.create(
    betas=["compact-2026-01-12"],
    model="claude-opus-5-5",
    max_tokens=16000,
    messages=messages,
    context_management={
        "edits": [
            {
                "type": "compact_20260112",
                "trigger": {"type": "input_tokens", "value": 50000},
            }
        ]
    },
)
```